A developer at an insurance brokerage has the tunnel running, a route for the private identity provider, and a list of OAuth URLs for the quote-lookup MCP server. He now needs to write instructions for the person who manages the Claude Enterprise organization.

An Owner or Primary Owner adds the connector with **Tunnel OAuth configuration**, the setting that holds those URLs. After removing any existing connector for the server, the Owner does the following in claude.ai:

1. Go to **Organization settings > Connectors**, click **Add** or **Add connector**, and pick the custom option. Select **Web** if asked for a type.
2. Enter the connector URL (the MCP server's tunnel hostname plus its path), the name and the authentication settings.
3. Open **Advanced** if it exists. With OAuth as the **Sign-in method**, turn on **Tunnel OAuth configuration** under **OAuth client**.
4. Enter the values and any client ID, then click **Add**.